Prompt caching on the Claude API depends on a matching prefix, and three mid-session changes to an agent invalidate the cache. Each one has a workaround. Instead of editing the system prompt, append a `{"role": "system", ...}` message to `messages[]`, on models that support it. Instead of switching models, spawn a subagent with the cheaper model for the sub-task and leave the main loop on one model. Instead of adding or removing tools, use tool search, which appends tool schemas so that the existing prefix is preserved.